**Can someone show me a properly tight `match` block for an Azure managed identity calling the Claude API?**

Use three checks together in the Anthropic federation rule:

```json
{
  "match": {
    "audience": "<APP_ID>",
    "claims": {
      "oid": "<full object ID of the managed identity>",
      "tid": "<TENANT_ID>"
    }
  }
}
```

`claims.oid` holds the managed identity's complete object ID and selects the workload. `claims.tid` holds your Microsoft Entra tenant ID. `audience` holds the exact `aud` value copied from a decoded token, which makes the rule turn away tokens that Entra issued for other applications. The example assumes v2.0 tokens, where `aud` is the client ID of the app registration representing the Claude API audience. With v1.0 tokens, `aud` is an identifier URI such as `api://<APP_ID>`.